**Lab: a first reply from Claude in TypeScript**

This lab goes from an empty project to a printed answer using the Claude API's TypeScript SDK.

**Step 1. Add the package.**

```bash
npm install @anthropic-ai/sdk
```

**Step 2. Make a credential available outside the code.** Any one of three will do: the `ANTHROPIC_API_KEY` environment variable, the `ANTHROPIC_AUTH_TOKEN` environment variable, or a profile created by `ant auth login`. A client constructed without arguments finds it, which is the preferred arrangement for local development. An `apiKey` option exists for the case in which one particular key has to be injected, but keys are not to be hardcoded.

**Step 3. Write the program.** `Anthropic` is the package's default export.

```typescript
import Anthropic from "@anthropic-ai/sdk";

const client = new Anthropic();

const response = await client.messages.create({
  model: "claude-opus-5-6",
  max_tokens: 16000,
  messages: [{ role: "user", content: "What is the capital of France?" }],
});

for (const block of response.content) {
  if (block.type === "text") {
    console.log(block.text);
  }
}
```

**Step 4. Break it on purpose.** Swap the loop for `console.log(response.content[0].text)` and TypeScript reports an error. The type of `response.content` is `ContentBlock[]`, a discriminated union: a set of block shapes told apart by their `type` field. Until the code tests `.type`, the compiler cannot treat the block as text, so `.text` is unavailable. Restore the loop afterwards.

**Step 5. Adapt the client if the key is not scoped to one workspace.** Such a key is used with the `anthropic-workspace-id` header, whose value is a workspace ID beginning with `wrkspc_`. The constructor's `defaultHeaders` option carries it:

```typescript
const client = new Anthropic({ defaultHeaders: { "anthropic-workspace-id": "wrkspc_..." } });
```